An e-commerce team has an automated pull-request reviewer that was tuned on an earlier Claude model. After switching to Claude Sonnet 5, their benchmark shows fewer of the known bugs being reported, and someone proposes rolling back.

The drop is likely a harness effect, meaning it comes from the prompts and scaffolding around the model, and likely does not reflect a capability regression. A code-review harness tuned for an earlier model might at first show lower recall (the share of real bugs that get reported) on Claude Sonnet 5. Precision (the share of reported findings that are real) typically goes up. Measured recall can fall even though Claude Sonnet 5's underlying ability to find bugs has improved, since the model might obey filtering instructions like "be conservative" more faithfully. Before rolling back, the team should inspect the review prompt for such wording and retune it.